**Q: Six small tools, maybe 2K tokens of schema in total. Worth turning on tool search?**

Not at that size. Tool search on the Claude API works with `defer_loading`: you set it on rarely-used tools, and their definitions load only when needed instead of occupying every request. That adds a search step, and the step pays for itself only once your schemas run past roughly 10K tokens. At 2K tokens it is overhead.

Revisit the question if the toolset grows or the schemas get heavy. MCP servers reach the 10K mark fast, so connecting them is a good moment to measure again. When you do adopt it, put `defer_loading` on the tools Claude seldom calls, then check cost and accuracy against your eval.